Sometimes a tool becomes available only after a Claude API conversation has started, as when an MCP server connects late. Appending it to `tools` as an ordinary tool causes the `tool_set_changed` prefix break, and earlier `thinking` blocks fail the preserved-thinking check. The working approach takes two steps on a model that accepts mid-conversation system messages. First, add the definition in deferred form, harmless as long as nothing references it, by setting `defer_loading: true`. Second, append a `role: "system"` message that announces the tool through a `tool_addition` block.